**Testing a new ECDSA key with `ssh <host>`**

`ssh <host>` is the final check after you add an ECDSA key alongside a DSA key for Claude Desktop SSH. Here `<host>` is the connection's **SSH host** value. Include the same `-p <port>` if you used one when adding the key to the server. Being signed in without entering your account's password shows that the key works. After this change of key, quit and reopen Desktop.

```bash
ssh <host>
```